# Worked example: logging a meeting in Salesforce with `crm-autopilot`

Suppose a business owner uses the `crm-autopilot` skill, part of Anthropic's small-business plugin, to log a sales meeting. Two people attended: a buyer already tied to the deal, and a colleague of the buyer who is not yet in Salesforce.

**Finding out who is on the deal.** Salesforce links a contact to an opportunity (a deal) through the `OpportunityContactRole` object. The roles are a child object and not a column on the opportunity, so they are read with a subquery in SOQL, the query language used for Salesforce reads:

```
SELECT Id, (SELECT ContactId, Role FROM OpportunityContactRoles) FROM Opportunity WHERE Id = ...
```

This fits in one read, because SOQL covers one level of child subquery, along with parent lookups such as contact → account and opportunity → account. If the owner asks for something wider, arbitrary joins are not possible in a single read. The request becomes two reads, and the skill's report says so.

**Setting the colleague's company.** A contact's company is held in the `AccountId` field. The skill tells Claude to compare the colleague's email domain with the existing Accounts. With exactly one match, Claude is to propose that Account. With no match, or with several, the field stays blank and Claude is to say so.

**Attaching the colleague to the deal.** The query returns only the buyer, so the colleague was at the meeting but holds no role on the opportunity. The instruction for this case is to propose adding the participant and never to add one silently. The write itself goes through the `dispatch` tool of Salesforce's Headless 360 connector, which the skill uses only for the one write the owner approved.